**Pod shows `Init:Error` and I can't tell which log to open**

*After changing `values.yaml` for our Claude Enterprise MCP tunnel, the new Helm pod sits in `Init:Error`. Do I read the tunnel client's log?*

Read the `check` container's log. That applies to both `Init:Error` and `Init:CrashLoopBackOff`:

```bash
kubectl -n mcp-tunnel logs <pod> -c check
```

What you do next depends on the kind of error. When it concerns a certificate, go through the causes of `tls handshake failed`. Any other error names a value: correct it, then apply the change.

Do this promptly, because the old pods serve only until they restart. If your install has a different name, use it in place of `mcp-tunnel`.